At a craft brewery, an agent reconciles ingredient orders against the brewing calendar. Some of its actions need a go-ahead, and the developer planned to gather those requests in a list and deal with all of them once the run finished. The run never finishes.

The brewery's agent runs on Claude Managed Agents, where a tool-use event whose `evaluated_permission` is `ask` marks a paused tool call. That pause has no time limit: the call waits indefinitely until the client answers it. Holding the answers until the end leaves the call sitting there.

The fix is to reply from inside the event loop. For every tool-use event with `evaluated_permission` set to `ask`, the code sends `user.tool_confirmation` when the event arrives. Prompt answers matter for another reason as well: without async tools, a paused call also blocks new messages to the session.